**Q: We run self-hosted Claude Managed Agents behind a model gateway that another team owns. I flipped on web tools this morning and now every turn is failing, even for agents that weren't searching. What did I miss?**

The likely cause is that the gateway rejects the `web_search` and `web_fetch` tool definitions. When that happens, every turn fails for agents with the default toolset. The gateway has to forward both definitions, unchanged, to a provider that runs those tools. Ask the gateway's owner to confirm that it does so. This check belongs before you set `web_tools.enabled: true` in the settings file, alongside confirming that your inference provider supports the web tools you need.